**Updating `subagents.predefined_agents` in Claude Managed Agents**

`subagents.predefined_agents` is the list, inside an agent's `multiagent` block, of saved agents it can delegate to, each pinned to a version. In Claude Managed Agents (beta), delegating to a newer version of a listed agent requires updating the delegating agent so that the list references that version. An update that doesn't send the list keeps the versions already pinned. In Python, an entry with an explicit version looks like this, where `agent` is the referenced agent:

```python
{"type": "agent", "id": agent.id, "version": agent.version}
```

The list is part of the `multiagent_20261001` type, which isn't available on Amazon Bedrock.